**Creating, reading and changing external storage entries in TypeScript**

A POST to `/v1/organizations/external_storage` creates an external storage entry for an organization, and a GET there lists entries as a `BetaExternalStoragesPageCursor`. One entry is read by GET and changed by POST at `/v1/organizations/external_storage/{external_storage_id}`. Creating, reading and changing all produce a `BetaExternalStorage`. The Anthropic TypeScript SDK provides these as the beta methods `create`, `list`, `retrieve` and `update` on `client.beta.organization.externalStorage`.

```ts
// client: SDK client; params: request parameters
client.beta.organization.externalStorage.update(externalStorageID, { ...params }); // -> BetaExternalStorage
client.beta.organization.externalStorage.list({ ...params });                      // -> BetaExternalStoragesPageCursor
```